`dispatcher.retentionDays` has to be `0` on the running release before a Kubernetes deployment of self-hosted Claude Managed Agents 0.17.0 or earlier is upgraded. Any higher value lets those releases delete files that a session still needs. Apply the change to the old release, using Argo CD or a similar tool if that is how you deploy. If you've paused an agent, leave the value at `0` until the sessions of that agent have run again.